**Q: Just checking: to see which tags one particular project has, I call the Claude API with the project's ID rather than a tag key ID, right?**

That's right. The beta Get Project Tags endpoint, documented in the Apps section of the Claude API's organization reference, retrieves a project's tags and identifies the project in the path:

```
GET /v1/organizations/apps/projects/{claude_project_id}/tags
```

Replace `{claude_project_id}` with the project's ID. The parameter `{project_tag_key_id}` belongs to other endpoints, the ones that retrieve a tag key or work with the values on its list. The same project path also accepts `POST`, which is the Update Project Tags endpoint for setting or removing a project's tags.